Spend limits in the Claude Enterprise Admin API are a generally available feature set for Claude Enterprise organizations. They were previously in public beta. With them, Claude Enterprise admins can set spend limits for the members of their organization and can approve or deny requests from members for higher limits, working through the API.